The Safety Cases API is in beta and is available on Claude Models on Google Cloud (Anthropic managed). Calls to it use the base URL without the workspace, the same form of URL that the Activity Feed and the workspace endpoints use. Of the three predefined IAM roles for this offering, two don't allow Safety Cases API calls; only `roles/claude.admin` does.